**`zodOutputFormat` in the Anthropic TypeScript SDK**

`zodOutputFormat` creates a JSON schema output format from a Zod schema, so that Claude's response is validated and parsed using Zod. It is imported from `@anthropic-ai/sdk/helpers/zod`, and `z` is imported from `zod/v4`. Its result is passed as `output_config.format` to `client.messages.parse()`, and the parsed value is read from `message.parsed_output`.

```ts
import { zodOutputFormat } from '@anthropic-ai/sdk/helpers/zod';
import Anthropic from '@anthropic-ai/sdk';
import { z } from 'zod/v4';

const client = new Anthropic();

const NumbersResponse = z.object({
  primes: z.array(z.number()),
});

const message = await client.messages.parse({
  model: 'claude-sonnet-5-6',
  max_tokens: 1024,
  messages: [{ role: 'user', content: 'What are the first 3 prime numbers?' }],
  output_config: {
    format: zodOutputFormat(NumbersResponse),
  },
});

console.log(message.parsed_output?.primes); // [2, 3, 5]
```